**Q: Some items in the commerce-agents retail storefront show an emoji tile instead of a photo. My guess is that this is deliberate and nothing is broken. Correct?**

Correct. In the retail storefront of the anthropics/commerce-agents repository, product photos live in `examples/retail/storefront-web/public/products/`. A product that has no image in that directory intentionally falls back to one of the storefront's built-in emoji tiles. The `IMAGE-CREDITS.md` file there lists nine images, including `AR-1106.webp` for the ACME Select 1080p Webcam with Auto-Framing and `AR-1508.webp` for the ACME Paws 10-Gallon Aquarium Starter Kit. An emoji tile on a product with no image file is the designed behavior.